Moving five rows down a wholesale bakery's order list moves only one row, and modifier clicks behave like plain ones. The TypeScript code that performs Claude's desktop actions reads a position and a key name and ignores everything else.

The computer toolset (beta, TypeScript and Python SDKs) passes more than that to a `BetaAbstractComputerToolset20260801` driver:

```typescript
protected override async left_click(
  ctx: BetaToolsetCallContext,
  input: BetaComputerLeftClickInput
): Promise<void> {
  await this.display.click(input.coordinate, input.text);
}

protected override async key(
  ctx: BetaToolsetCallContext,
  input: BetaComputerKeyInput
): Promise<void> {
  await this.display.press(input.text, input.repeat ?? 1);
}
```

For `left_click`, `coordinate` is `[x, y]`, or null or undefined for a click at the cursor, and `text` is a modifier to hold, such as `"shift"`. Returning nothing makes Claude read "Clicked." For `key`, `repeat` is optional, hence the default of 1, and the SDK doesn't limit the count. `this.display` is the bakery's own wrapper. Implementing `key` requires a `confirm` callback unless `configs` turns it off.